**Q: Same ownership check for every Claude credential? I figured one quick request each, then read the header.**

That works for most keys and is harmful for one kind. When auditing a Claude Managed Agents (beta) `limited` sandbox, first see where the code sends each credential.

If it goes to a `/v1/claude_code/routines/` URL, it is a Claude Code routine token. Leave it untested, since a valid request starts a run. The token belongs to the claude.ai organization that owns the routine: switch to that organization and read the **Organization ID** under claude.ai > Settings > Account, or ask the routine's owner.

For any other key, make a Claude API call from outside the sandbox. The `anthropic-organization-id` response header identifies the owner.